After a year of growth, an open-source maintainer is tidying her plugin catalog. She wants `py-fmt` to be called `python-format`, and she is dropping `old-lint` altogether. So far the history of these changes exists only in a note she keeps for herself.

Claude Code lets the marketplace file carry that history. `marketplace.json`, which defines a plugin marketplace, accepts an optional top-level object called `renames`. Each key is a former plugin `name`. Its value is the plugin's current name, or `null` when the maintainer removed the plugin.

```json
"renames": {
  "py-fmt": "python-format",
  "old-lint": null
}
```

The map runs from old to new, so `py-fmt` is the key and `python-format`, the name now used by the entry in the `plugins` array, is the value. The `null` marks `old-lint` as removed rather than renamed.